In the Claude marketplace, the Verified developer tier marks plugins from developers whose identity Anthropic has verified. One plugin with that tier, found under the Marketing, APIs and Websites categories, was made by Automations.app. It appears in the marketplace under the name Keyword Research Skills - Automations.app.